Scripts that the Claude Managed Agents (beta) server paused over a large amount of unread agent output are at risk in a capped session with async tools. They are ended when their thread no longer has a call that is running or waiting on you. The deadline for rescuing them is the moment any open call on the thread gets its result, and your own answer to a waiting call counts. Before that moment, raise the session budget or remove it.